A head of paid acquisition at a software firm wants evidence that someone with no programming background can automate ad production with an AI coding tool. Before asking her team to try, she would like a published account she can forward to them.

Anthropic published one on January 26, 2026, titled "How Anthropic's Growth Marketing team cut ad creation time from 30 minutes to 30 seconds with Claude Code." Its subject is Austin Lau, a growth marketer at Anthropic. The article follows him from never having opened a terminal to building Figma plugins and automated ad generation workflows, all without writing a single line of code. It suits her purpose because the person profiled is a marketer, not an engineer, and the title states the claimed result: ad creation time fell from 30 minutes to 30 seconds.